**Reading a permission outcome in Claude Managed Agents: a decision guide**

Three types in the beta Claude Managed Agents session Events API describe how a permission was evaluated. Which one a client consults depends on the question it needs answered.

*What was the outcome?* The relevant type is `BetaManagedAgentsAgentEvaluatedPermission`. Its value is `"allow"`, `"ask"` or `"deny"`.

*Which policy produced that outcome?* `BetaManagedAgentsAgentToolEvaluation` names the resolved `permission_policy` behind `evaluated_permission`. It has three listed variants:

- `BetaManagedAgentsAgentToolEvaluationAlwaysAllow`
- `BetaManagedAgentsAgentToolEvaluationAlwaysAsk`
- `BetaManagedAgentsAgentToolEvaluationAuto`

*What did the server judge for this particular invocation?* That question applies under the auto permission policy, where the tool evaluation also carries the judgement. The type that represents the server's per-invocation judgement is `BetaManagedAgentsAgentAutoEvaluatedPermission`, whose variants are `BetaManagedAgentsAgentAutoEvaluatedPermissionAllow`, `BetaManagedAgentsAgentAutoEvaluatedPermissionAsk` and `BetaManagedAgentsAgentAutoEvaluatedPermissionDeny`.

*Can the judgement and the top-level outcome disagree?* They cannot. The type of the auto judgement always equals the event's top-level `evaluated_permission`. A client that reads `"ask"` at the top level of an event evaluated under auto will find a judgement of the same type.

*What if a variant is unfamiliar?* Both `BetaManagedAgentsAgentToolEvaluation` and `BetaManagedAgentsAgentAutoEvaluatedPermission` are documented with the same warning: "Open union: clients must tolerate unknown variants." Code that branches on either of these two types needs a path for variants it does not recognize, in addition to branches for the three listed ones.